**Checklist request: what does IAM need before a self-hosted Claude Managed Agents worker can run on Claude Platform on AWS?**

Self-hosted environments are supported there, and the worker setup has two parts.

1. Authentication: the worker uses either AWS IAM (SigV4 request signing) or an API key generated in the AWS Console.
2. Permissions: attach the `AnthropicSelfHostedEnvironmentAccess` managed policy to the principal that the worker runs as.

Leave the usual environment key off the list. A Console-generated environment key, the `sk-ant-oat01-...` value normally supplied as `ANTHROPIC_ENVIRONMENT_KEY`, does not work against the AWS endpoint. Also plan around one limit: sessions on self-hosted environments on this platform can't have memory stores attached.